**Which scopes cover sign-ups for on-demand video in Zoom Events, including the questions on the registration form?**

Those endpoints fall under Video On-Demand (VOD) Registrations. The Zoom plugin's granular OAuth scopes reference, in Anthropic's knowledge-work-plugins repository, lists four of them. List VOD Registration uses `zoom_events:read:vod_registrations`, and VOD channel registration uses `zoom_events:write:vod_registration`. The read scope is plural and the write scope is singular, so copy them exactly.

For the questions, Get VOD Registration Questions uses `zoom_events:read:vod_registration_questions`, and updating VOD channel registration questions uses `zoom_events:update:vod_registration_questions`. Each of the four scopes also comes in an `:admin` form, such as `zoom_events:write:vod_registration:admin`.